**Q: My Claude Managed Agents session finished and the agent says all tests pass. Can I just trust that and move on?**

The Claude Cookbook's Managed Agents tutorial (April 8, 2026) recommends not taking the agent's word for it. Send a follow-up `user.message` to the same session that has the agent re-run every assertion and print the final file. This catches over-fixing, or a regression introduced between the last in-loop test run and the end of the turn. In Python (beta namespace):

```python
from utilities import stream_until_end_turn

client.beta.sessions.events.send(
    session_id=session.id,
    events=[{
        "type": "user.message",
        "content": [{
            "type": "text",
            "text": (
                "Re-run every assertion from /mnt/session/uploads/test_calc.py "
                "against your final calc.py, then cat the final "
                "/mnt/session/outputs/calc.py."
            ),
        }],
    }],
)
stream_until_end_turn(client, session.id)
```

The helper `stream_until_end_turn` comes from the Cookbook's `utilities.py` and prints the agent's output until the turn ends.